The tunnel certificate API is the Anthropic API through which the setup component of an MCP tunnel stack in Claude Enterprise adds its certificate authority (CA). The API is in beta. If your own code calls it with a setup token, the credential that permits adding, viewing, and revoking a tunnel's CAs, the request must carry this required header:

```
anthropic-beta: mcp-tunnels-2026-06-22
```